Capital Structure is a compact sub-table that sits below the Financial Summary in S&P Global's Corporate Development tear sheet (tear-sheet skill, anthropics/financial-services). It lists Total Debt, Cash & Equivalents, Net Debt and Net Debt / EBITDA, pulled from balance sheet data already retrieved. One sentence beneath it interprets leverage for an acquisition. The skill's example reads: "Net debt of $X represents Y.Yx EBITDA leverage, which is manageable for an investment-grade acquirer but would compound leverage in an LBO scenario."